The `update` method on `client.beta.organization.rbac_groups` (Anthropic Python SDK) gives a Claude Enterprise group a new name through the Admin API. Pass the group ID positionally and the new name as the keyword `name`, the one field open to editing.

```python
client = anthropic.Anthropic()

group = client.beta.organization.rbac_groups.update(
    "rbac_group_01UvWxYzAbCdEfGhIjKlMn", name="Platform Engineering"
)
print(f"name: {group.name}")
```

The key needs `write:rbac_groups`. Calling it on a `scim` group, which the identity provider owns, returns 400.